A laundromat chain's Java back office leaves its dependency versions unpinned. Its code for listing Claude's uploaded instruction folders was written against the preview types, and the maintainer wants a version ceiling that keeps it working until there's time for a rewrite.

The folders are Agent Skills, and the boundary is the first SDK release whose beta Skills namespace stops sending `skills-2025-10-02` and returns the same shapes as the non-beta one. For Java that release is 2.59.0, where `client.beta().skills()` starts matching `client.skills()`. The equivalents elsewhere are Python 1.2.0, TypeScript 0.122.0, Go 1.68.0, PHP 0.45.0, Ruby 1.67.0, and C# 12.44.0.

Releases earlier than these are typed to the beta shapes, with fields such as `display_title` and `latest_version`. Because the back office depends on those types, it should stay below Java SDK 2.59.0 until its code has been migrated.